High school students can open an ELA lesson by writing alone, before any discussion, on a question that is precise and genuinely arguable. At the end they judge that opening argument themselves: "what evidence would you add or revise?" Four phases sit between this Launch and Formative Check, namely Close Reading, Academic Discussion, Craft & Language and the Writing Task. This typical arc, scaled to each request, is the grades 9–12 band "Rhetorical Sophistication and Sustained Argument" in the `k12-lesson-plan-creation` skill from Anthropic.